Company-deployed remote MCP servers already exist from several providers. Each offers remote access to services and tools, using the MCP protocol to do so, and a developer building on the Claude API can connect to it through the Anthropic MCP connector API. These are third-party services, so users should limit their connections to the servers they trust and should look over a server's security practices and terms beforehand.